**Can I compare a staging request against a production response ID with cache diagnostics? They're in separate workspaces.**

No. The fingerprint that cache diagnostics stores for a response is scoped to your organization and workspace, so a `previous_message_id` from another workspace yields `previous_message_not_found`. That type means no fingerprint exists for the ID you supplied. It isn't evidence that your request changed.

Two other typical causes give the same result: the earlier request left out the `diagnostics` object, or too much time passed since it was sent. On the Claude API, compare the `anthropic-workspace-id` response header on both responses to check the workspace. Then include `diagnostics` on every turn and keep consecutive turns close together in time.